When you call the Admin API with plain cURL, you supply the version and beta headers on your own. For connecting a Google Cloud Storage bucket as customer-owned storage under Claude Platform's Enterprise Frontier Safeguards beta, the version value is `2026-10-21` and the beta value is `efs-2026-10-01`. The first goes in `anthropic-version` and the second in `anthropic-beta`, on all of the setup requests. As cURL options, they look like this:

```bash
-H "anthropic-version: 2026-10-21" \
-H "anthropic-beta: efs-2026-10-01"
```